**Composition keywords and validation cost in SEP-2106**

Composition keywords (`anyOf`, `oneOf`, `allOf`, `if`/`then`/`else`) and `$defs` make JSON Schema expressive, but pathological combinations of them can be expensive to validate. SEP-2106, the Final Model Context Protocol (MCP) proposal created 2026-01-06, therefore says implementations SHOULD apply reasonable bounds. Its examples are a maximum schema depth, a cap on the total number of subschemas, or a per-validation time budget. The bounds keep a malicious tool definition from acting as a CPU denial-of-service vector against the validator.